# Lab exercise: a stock lookup tool in Java with Claude Opus 5.6

**Goal.** Let Claude answer an inventory question by calling a class that a warehouse application already contains. The exercise uses the Java SDK's tool runner, a beta helper that runs a tool whenever Claude requests it and returns the result to Claude.

**Starting code.** `Warehouse` stands in for existing application logic, and `CheckStock` describes the tool's input.

```java
static class Warehouse {
    double unitsOnHand(String item) {
        return 42;
    }
}

@JsonClassDescription("Look up how many units of an item are in stock")
static class CheckStock {
    @JsonPropertyDescription("Name of the item")
    public String item;
}
```

**Task.** Pair `CheckStock` with a function, start the runner, and print each message.

**Solution.**

```java
void main() {
    AnthropicClient client = AnthropicOkHttpClient.fromEnv();
    Warehouse warehouse = new Warehouse();

    BetaRunnableTool checkStock = BetaRunnableTool.of(
        CheckStock.class,
        input -> BetaToolResultBlockParam.Content.ofString(
            String.valueOf(warehouse.unitsOnHand(input.item))));

    BetaToolRunner runner = client.beta()
        .messages()
        .toolRunner(MessageCreateParams.builder()
            .model(Model.CLAUDE_OPUS_5_6)
            .maxTokens(1024)
            .addUserMessage("How many desk lamps do we have?")
            .addTool(checkStock)
            .build());

    for (BetaMessage message : runner) {
        IO.println(message);
    }
}
```

**What to notice.**

1. `BetaRunnableTool.of`, from `com.anthropic.helpers.BetaRunnableTool`, takes the input class first and the lambda second. The lambda's `input` is a `CheckStock` instance, so `input.item` needs no JSON parsing.
2. The `warehouse` object was created outside the lambda and is used inside it. A database client or API wrapper can be shared with a tool the same way.
3. The stock count is a `double`, so `String.valueOf` converts it before `ofString` wraps it in the `BetaToolResultBlockParam.Content` that the function must return.
4. `MessageCreateParams` here is the beta type from `com.anthropic.models.beta.messages`, reached through `client.beta().messages()`, and the loop yields `BetaMessage` objects.